**Q: New user here. If the automatic check decides one of Claude's terminal commands is a problem, do I get a prompt so I can approve it anyway? My company runs Claude Desktop on Claude Platform on AWS.**

No, you don't get a prompt. The check you mean is the shell command review: in Claude Desktop 19.39161.1 or later, a Claude-tab session in **Manual** mode has the inference provider, Claude Platform on AWS, review Claude's shell commands and the sub-agents it starts. When that review flags a command, the command isn't run, and Claude doesn't ask you about it. A command that receives no verdict at all is a different case, which your organization's `builtinToolPolicy` setting decides.